# Decision Guide: Removing the Claude Slack App and What Happens to Its Data

Removing the Claude app, used for Claude Tag, from Slack has different effects on the Claude data held on Anthropic's side depending on how the app was installed. Find your case before removing anything.

**The app is installed on a workspace, and no org-wide installation covers it.** Uninstalling removes the app from Slack and deletes the workspace's Claude data on Anthropic's side. Disconnecting the workspace from the Claude console deletes the data in the same way. On Slack Enterprise Grid, this case applies when the app was installed on an individual workspace and you uninstall it there. Content that Claude posted, such as messages, canvases and files, remains in Slack and follows your workspace's own retention settings.

**The Grid is connected to Claude, and an org-wide installation also includes the workspace.** Uninstalling the workspace's own app does not stop Claude from working there, and the data might not be deleted.

| Goal | Action |
|---|---|
| Delete the data | Ask a Slack Org Owner or Org Admin to remove the workspace from the org-wide installation, then uninstall the workspace's app |
| Keep the data | Leave the workspace's own installation in place |

For deletion the order matters: the removal from the org-wide installation has to come before the uninstall.

**You are removing the org-wide installation itself.** Taking it off the whole grid, or off one of the grid's workspaces, deletes no data on its own. Deletion needs a step on the Claude side: ask an Owner of the Claude organization to disconnect the Grid in the organization's Claude Tag settings.